To decide whether a CRM, portfolio platform or other system can be called while preparing for a client review, two checks count: its tools are already in Claude's tool list, or a `ToolSearch` by the system's name returns them. Searching matters because, where `ToolSearch` is offered, tools may stay hidden until it loads them, so each unlisted data source needs a search by name. Where the session has no `ToolSearch`, whatever the list shows is every tool available. This rule belongs to the `/pre-meeting` skill of Claude for Financial Advisors, the Anthropic plugin for Claude Cowork.